Removing a handoff between two subagents also removes the summary lost in it, and the main agent barely changes because two list entries become one. For that reason Anthropic's single-agent-loop-kit regards combining two subagents as cheap and fairly safe. Candidates are pairs that appear together in most traces, read the same data, or chain on each other's output, and a pair's rank comes from its busier member. Two thin subagents may skip the combination and be folded into the main agent in a single change. In the audit's inventory, each member of the pair names its partner in the verdict `merge:<other>`.